Tomasz teaches guitar and wants a website for his lessons. He has one web address in mind and needs to learn whether someone else has taken it. If it is gone, he has no second choice ready and would welcome some alternatives.

The GoDaddy plugin for Claude includes two domain tools that line up with his two questions. A domain is the name in a web address, and a tool is an action that a plugin makes available in chat. The two tools are:

- `check_domain_availability`
- `suggest_domains`

Going by their names, the first fits the question of whether Tomasz's preferred name is available, and the second fits his need for other ideas. The plugin's listing in the Claude marketplace says that starting from a business idea to see available domains requires no account.